**Checkboxes and radio buttons in fill_form: what value format?**

For the `fill_form` action that Anthropic's `/pdf-viewer:fill-form` command uses through the `interact` tool, checkbox and radio button values are given as `true` or `false`, or as the option string. They go in the same list as text fields, shaped as `fields: [{name, value}, ...]`, with the field's name and its value. In the command's W-9 example, for instance, the field `c1_1` turns out to be the "Individual" checkbox. The command is part of the PDF Viewer plugin in the anthropics/knowledge-work-plugins repository.